Every Monday, an IT administrator named Grace posts the same reminder: please don't choose "Default" in Claude Code, pick Sonnet or Haiku by hand. She would rather have the tool handle it.

Claude Code's `enforceAvailableModels` setting does that. It extends `availableModels`, the allowlist of models users can switch to, so that it also covers the Default option. Grace sets it to `true` in managed settings next to a non-empty list:

```json
{
  "availableModels": ["sonnet", "haiku"],
  "enforceAvailableModels": true
}
```

Placement matters. If her organization delivers managed settings through more than one source, she deploys both keys together in the highest-ranked managed source she delivers. There is one exception: Claude apps gateway sessions don't use this recipe and follow a separate procedure for starting sessions on a model the policy allows.